The review-reputation skill in Anthropic's Small Business plugin favors a broad keyword list when Claude searches Gmail for customer complaints. It leaves the job of filtering signal from noise to theme extraction, which groups customer feedback under themes such as "Slow shipping." The skill states its reasoning directly: "over-inclusion is cheaper than a missed theme."